During a usability session, designer Noor watched a participant click a button labeled "More" in her team's fitness panel inside Claude. A dialog came up with a long web address, the participant didn't recognize it, and he backed out.

The panel is an MCP App, and the dialog is Claude's **Open external link** confirmation modal, which displays the destination URL of a `ui/open-link` request before navigating. It can still appear even when a Connectors Directory connector has allowlisted its destinations, so the app's own UI should give enough context that the URL in the modal is recognizable to the user. Noor can rename the button to say where it leads, for example "Read the setup guide on docs.example.com". When the modal then shows an address on `https://docs.example.com`, it matches what the user just read.